**Claude Code said an action "was not reviewed and did not run" and that it would try to compact. How can I tell if that compaction failed, and what then?**

Watch the messages on later actions. The `was not reviewed and did not run` denial means the conversation is too long for auto mode's classifier. Should the announced compaction fail, subsequent actions that the classifier can't check receive one of two different messages:

* a `gave no verdict (the conversation is too long for the check)` denial
* `Auto mode classifier transcript exceeded context window`

The fix is identical for both: shorten the conversation yourself by running `/compact` at the Claude Code prompt. If you disabled auto-compact earlier, re-enable it so Claude Code compacts without your help next time.